A task with clear criteria for judging an answer, and with something to gain from several rounds of revision, is a strong candidate for a generate-and-critique loop. A coding problem checked for correctness, time complexity and style is one example. For work with both of those properties, the Claude Cookbook's December 2024 recipe offers the evaluator-optimizer workflow, where one LLM call writes the answer and a second LLM call reviews it and returns feedback.